**Q: My manager approved a remote MCP server on the grounds that "Anthropic recommends it," because it appears among the examples in the Claude Platform docs. Is that reasoning sound?**

No. Appearing among those examples is not an endorsement. The listed remote MCP servers are third-party services designed to work with the Claude API, and Anthropic does not own them, operate them, or endorse them.

A remote MCP server offers remote access to services and tools over the MCP protocol, and developers reach it through the Anthropic MCP connector API. The approval needs a different basis: review that server's security practices and terms, and connect only if your team trusts it. The listing tells you that the server is designed to work with the Claude API, which is a separate matter from a recommendation.